**Q: A coworker keeps typing `/simplify` and `/batch` in Claude Code. Which plugin are those from?**

Neither comes from a plugin you have to track down. `/simplify` and `/batch` are bundled slash commands, meaning they ship with Claude Code itself. Both were added together in version 2.1.63, released on February 28, 2026.

If you type one of them and Claude Code doesn't offer it, the first thing to check is your installed version:

```
claude --version
```

An installation older than 2.1.63 predates the release that introduced the two commands. Your coworker was most likely just running a build from February 28, 2026 or later.